`zoom_commerce:read:billing_documents:admin` is the one granular OAuth scope listed for every Zoom Commerce billing endpoint in `granular-scopes.md`, the Zoom plugin's reference in Anthropic's knowledge-work-plugins repository. It covers three calls: getting the PDF document for a billing document ID, getting all billing documents for a distributor or a reseller, and getting detailed information about a specific invoice for a distributor or a reseller.